An email summarizer that can neither send nor delete messages, a database tool confined to read-only queries, and an API held to minimal create, read, update and delete (CRUD) operations all share one idea: each agent tool has limits on what it can do. Anthropic's guide "Zero Trust for AI Agents" offers these three cases to show least agency, a term coined by OWASP, in practice.